**Choosing the prefix for a connector's API key**

If a remote Model Context Protocol (MCP) server expects its API key after the word "Bearer," paste only the key when adding the custom connector in Claude and pick "Authorization: Bearer," which supplies the word. A server that expects a different prefix, "Basic" for example, needs "Authorization (no prefix)" with the prefix typed in by you. A key added for a Team or Enterprise organization is shared by all of the connector's users and should be scoped accordingly. Both options are listed under Send as for the "API key" sign-in method.